Before letting her team use a new tool on outgoing contracts, a head of legal operations wants to know what happens between handing over a file and the signers receiving it. The /signature-request skill in Anthropic's Legal Productivity Plugin lays out a workflow of four steps.

1. **Accept the document**, as an upload, a link or a reference.
2. **Run the pre-signature checklist**, which verifies points such as final form, attached exhibits and entity names.
3. **Configure signing**, by gathering signers, signing order, internal approval needs and copy recipients.
4. **Route for signature**, through a connected e-signature tool or, without one, with signing instructions.

The checklist comes second, ahead of configuration and routing, so the document is verified before it is sent. The skill assists with legal workflows but does not provide legal advice.